**Q: First week on this codebase. We have a Workload Identity Federation token that checks whether customers are linked. Is that also what I send to read usage and cost numbers?**

That token is the wrong credential for usage data. It belongs to your Linked billing app's operator service account, whose federation rule grants the `workspace:developer` scope by default, not `org:admin`. That scope is what status checks and the unlink endpoint require.

The Usage and Cost Analytics API takes an Admin API credential. Two examples are an Admin API key and an OAuth access token that carries the `org:admin` scope. Use one of those for the usage calls, and don't add `org:admin` to the operator service account, because that scope covers the whole Admin API. Linked billing is part of Claude Platform OAuth, a Beta Service.